**Why users' plugins disappear after a marketplace address change**

Suppose an administrator relocates the organization's plugin catalog to a different repository, updates the configuration, and finds that Claude Desktop on 3P has uninstalled the plugins users had from it. The cause is that any change to `repo`, `url` or `path` in an `allowedPluginMarketplaces` entry makes the entry count as a brand-new plugin marketplace, and the old marketplace's plugins are removed. When the new source holds the same marketplace, the way to avoid the loss is the move procedure built around `expectedName`, with every device on version 3.6556.1 or later.